**`tool_addition` / `tool_removal` blocks and the Ruby tool runner**

`tool_addition` and `tool_removal` are blocks that you can append yourself to add or remove a tool mid-conversation. The Anthropic Ruby SDK's beta tool runner (`client.beta.messages.tool_runner`) has its own methods for that purpose, `#add_tools` and `#remove_tools`, which need `betas: ["inline-tools-2026-09-15"]`. For any given tool, use either the methods or your own blocks, and never both.